Green checkmarks fill the nightly report at a perfume house: every Slack workspace, channel and access package that the script fetched matches company policy for Claude. The developer is ready to call the review complete.

One step remains, because the lists in the Claude Tag API (beta, Claude Enterprise organizations only) leave out some access and some channels. Channel lists hold only channels that are set up; any other channel follows its workspace. Enterprise Grid workspaces that aren't set up may be missing too. Among Bundles, the named sets of access such as connectors and repositories, the API omits those that Claude Tag manages. A Bundle's targets show only channels and workspaces, so an attachment to the Slack defaults, or a rule covering many channels, doesn't appear.

An audit against policy therefore includes a check of claude.ai, and the report should list it as a required step.